**Resubmitting a mod's lost prompt after an interruption**

To resend a prompt lost when the user stopped a Claude Code turn, a mod remembers the text and tries again in a `turn.complete` hook, declared inside `register`. Emptying the stored value beforehand prevents duplicate submissions. Leaving the retry unawaited keeps the hook from staying open until the new turn starts. A JavaScript wrapper above `register` reads the reason from `result?.drop` or the caught error; here it's named `submitPrompt`.

```javascript
let pendingText = null

async function submitPrompt($, text) {
  let reason
  try {
    const result = await $.prompt.submit({ text })
    reason = result?.drop ?? ''
  } catch (error) {
    reason = String(error?.message ?? error)
  }
  const refused = reason.includes('the session was stopped and nobody has sent input since')
  const dropped = reason.includes('was removed from the queue before it ran')
  if (refused || dropped) pendingText = text
}

on('turn.complete', async ($, e, next) => {
  if (pendingText !== null) {
    const text = pendingText
    pendingText = null // clear before retrying
    submitPrompt($, text) // not awaited
  }
  return next(e)
})
```